**Q: No need to write down the Terraform command for our Claude storage bucket, is there? I can always copy it from the Console later.**

Save it now. With Google Cloud customer-owned storage in Enterprise Frontier Safeguards (beta), the Claude Console dialog shows both `terraform` commands with your values, but it stops showing the command once the test passes (Console route) or the bucket is activated (Admin API route). Keep the apply command and the whole folder that holds `customer-bucket-setup-gcs.tf`.

With example values, the commands are:

```bash
terraform init
terraform apply \
  -var "project_id=acme-claude-storage" \
  -var "project_number=123456789012" \
  -var "organization_id=8a3f2c1e-5b7d-4e9a-a1c6-2f4e8d0b7c35" \
  -var "bucket_name=acme-claude-retention" \
  -var "region=us-east5"
```